Ingrid, a cloud engineer at a mapping company, is reading setup screens for letting Claude reach a cloud role from Slack. The screens keep saying "connection," while her admin talks about "connectors," and she has drafted a bug report about the typo.

The wording is deliberate. In Claude Tag, a connector is a service reached with a credential of its own, such as an API key that belongs to the agent identity. The federated access pages and their console screens say **connection** for a gateway, cloud role or authorization server that Claude reaches with a token instead of a stored key.

Ingrid's cloud role, reached by token, is what those screens call a connection. When she compares notes with her admin, the useful question is whether Claude presents a token or relies on a stored key.